# Reference card: fast mode retry settings in each Anthropic SDK

**When retries matter.** Fast mode (`speed: "fast"` on a Claude Messages API request) has its own rate limits, and it also has ramp limits, which can trigger after a sharp increase in usage. Going beyond those limits, or beyond fast mode capacity, yields a `429` or `529` error.

**Default behavior.** An SDK that receives a fast mode `429` tries again on its own, at most twice unless you configure a different number. Ahead of every retry it pauses for as long as the `retry-after` response header says. Fast mode rate limits replenish tokens continuously, so the pause is typically brief, and the request succeeds when capacity becomes available.

**Name of the setting.**

| SDK language | Retry setting |
| --- | --- |
| C# | `MaxRetries` |
| Go | `option.WithMaxRetries()` |
| Java | `.maxRetries()` |
| PHP | `maxRetries` |
| Python | `max_retries` |
| Rust | `.max_retries()` |
| TypeScript | `maxRetries` |

In Python, the setting can be applied to one call:

```python
import anthropic

client = anthropic.Anthropic()

message = client.with_options(max_retries=0).messages.create(
    model="claude-opus-5-5",
    max_tokens=1024,
    speed="fast",
    messages=[{"role": "user", "content": "Hello"}],
)
```

**Warning about zero.** A value of `0` makes a rate-limited request fail at once, but its effect is wider than `429` errors. The SDK also stops retrying other transient failures, including overloaded and internal server errors. Code that uses `0` should resend the request itself after those failures.